Leo runs his studio's Git server and wants agent sessions to work with it freely, except that they must never delete anything, even by addressing a machine by its number.

A request hook for Claude Code's self-hosted Agent Proxy fits: an executable named `request` that runs before Anthropic checks a request. This one blocks `DELETE` requests to `git.example.com` or to any IPv4 address with exit 2, which returns a 403, and passes everything else on with exit 0.

```sh
#!/bin/sh
read -r method target _ || exit 1
host=${target#*://}
host=${host%%[:/]*}
case "$host" in
git.example.com) ;;
*[!0-9.]*) exit 0 ;;
esac
if [ "$method" = DELETE ]; then
  echo "deletes are blocked by our proxy rules" >&2
  exit 2
fi
exit 0
```

It assumes that `SELF_HOSTED_AGENT_PROXY_STRIP_HEADERS` names the override headers `X-HTTP-Method*`, `X-Method-Override`, `X-Original-*`, and `X-Rewrite-URL`, because a server can use the method named in such a header.